Dynamic Client Registration (DCR) lets Claude register itself as an OAuth client, and it depends on the authorization server exposing a `registration_endpoint`. When the server behind a Claude connector has no such endpoint, the developer has three options: expose a `registration_endpoint`, support a Client ID Metadata Document (CIMD) instead, or switch to `oauth_anthropic_creds`, in which Anthropic holds a client that the developer creates. The third option is available only if the listing doesn't use a URL pattern, where each user enters their own URL.